# Decision guide: will Claude Desktop usage analytics answer your question?

This guide is for administrators of Claude Desktop third-party (Desktop 3P) deployments who work in the Enterprise Admin Console.

**First, can you use it?** Usage analytics starts switched off. If your organization is HIPAA-ready or has customer-managed encryption keys, the feature can't be turned on.

| Your question | Does usage analytics answer it? |
| - | - |
| How much does each person use Claude Desktop? | Yes. It counts sessions and tokens in the Claude and Code tabs for each user and can show estimated cost. |
| What have administrators changed? | No. Use the console's audit record of administrator changes, a separate capability. |
| What are people asking Claude, and what does it answer? | No. Reports never contain prompts or responses. |
| Which files, tools or connectors do people use? | No. File names and contents, tool names, tool inputs and outputs, folder or project names, connector names and host names are never reported. |
| Did a member's Claude Code in a terminal, IDE or script receive our settings? | Yes, for members you allow to sign in from Claude Code, while reporting is on. |
| Are those settings in effect, and did our hook run? | No. A recorded download shows receipt only, so check settings and hooks separately. |
| Which computer downloaded the settings? | No. A download record doesn't identify the computer. |

A Claude Code settings download record holds the member's Claude account ID, your organization's ID and inference provider, the time, the Claude Code version, and fixed labels such as the product name and plan type. Anthropic keeps each record for 365 days.